**What can happen to an MCP extension after a vulnerability report**

When a vulnerability is reported in a Model Context Protocol (MCP) extension, the extension can be archived. Its maturity offers no exemption: a Stable extension can be archived just as a Beta or Experimental one can. A vulnerability report is an example of a trigger, not the only one. The people who hold this authority are the Core Maintainers, and SEP-3392, the Extension Lifecycle proposal created on 2026-09-25, confirms that they retain it.